**Proxy and gateway handling in Claude Code 2.1.332**

Claude Code 2.1.332 improved two behaviors for people working behind a proxy or gateway. When the proxy or gateway cuts or damages a compressed response, the turn ends with an error in plain words instead of raw "ZlibError fetching" text. The release also improved recovery for long conversations behind a proxy or gateway with a request size limit, where every message and `/compact` had failed with a 413.